Yusuf is a backend developer reviewing a web data plugin that his product manager wants to add to Claude. He has seen its dataset tools, and he asks whether it also has anything for data organized by key, where a record is looked up by its name.

The Apify plugin for Claude includes four tools for key-value stores, listed separately from its dataset tools:

```
get-key-value-store
get-key-value-store-keys
get-key-value-store-list
get-key-value-store-record
```

All four share the stem `get-key-value-store`. The first is the stem alone, and the rest end in `-keys`, `-list` and `-record`, names that point to a store's keys, a list of stores and a single record. Yusuf copies them into his review exactly as they appear under Tools on Apify's Claude marketplace listing, noting that the last one is singular: `record`.